Does the Claude API guarantee that a generated age lands between 0 and 150 because the PHP model says so? It does not. With structured outputs, where Claude answers in JSON that fits a schema, the schema sent for this property contains no range keywords:

```php
#[Constrained(description: 'Age in years', minimum: 0, maximum: 150)]
public int $age;
```

The limits are appended to the description text, and the check on the returned value happens in the Claude PHP SDK. This is how `minimum` and `maximum` on `#[Constrained]` work, as SDK-validated constraints.